**Why can Claude reach a site that appears in none of our Claude Tag Bundles? I expected deny by default.**

Most likely your environment permits it. Domain entries (a Bundle's allow and block rules) aren't the last word for unlisted hosts. In an environment that Anthropic hosts, a request that matches no entry and no Bundle credential at any level falls to the environment's network access setting, and it goes through only if that setting allows it. With a tighter setting, the same request wouldn't pass.

One kind of host skips this fallback: if an allow entry limits it to some methods or paths, an unmatched request is refused. Entries for `*` or limited only by port don't count for that. The Claude Tag API is in beta for Claude Enterprise organizations.